**In the openshell-policy example from anthropics/claude-quickstarts, does the agent's code run on Anthropic's servers?**

No. In the reference at `managed-agents/self-hosted-sandboxes/openshell-policy`, the Claude Managed Agents API runs at Anthropic and handles agents, sessions and the agent loop, but it never runs agent code. Each session's tools run in an NVIDIA OpenShell sandbox on the sandbox host. Work reaches that host through `start.sh`, which runs the poller from the neighbouring `../openshell` quickstart. The poller claims sessions from the worker environment using the environment key, and `start.sh` runs it with `ON_WORK_HOOK=dispatcher/hook.sh` so that the policy hook makes the decisions for each claimed session.